**Q: I block certain prompts with a hook in my TypeScript Agent SDK project, but I'd like the block message not to repeat what the user typed. Can that be turned off?**

Yes. Set `suppressOriginalPrompt` in the `hookSpecificOutput` of your `UserPromptSubmit` hook. This boolean applies when the hook's top-level `decision` is `"block"`, and it leaves the original prompt out of the block message.

```typescript
return {
  decision: "block",
  reason: "That request is outside this agent's scope.",
  hookSpecificOutput: {
    hookEventName: "UserPromptSubmit",
    suppressOriginalPrompt: true,
  },
};
```

The `UserPromptSubmit` output in the TypeScript Agent SDK has two other optional fields, both strings: `additionalContext` and `sessionTitle`.